**yolo-training (Ultralytics YOLO plugin)**

`yolo-training`, a skill in the Ultralytics YOLO plugin for Claude, is for training, fine-tuning or validating Ultralytics YOLO models in Ultralytics Platform, on cloud GPUs or in local code. It covers the Python method and the CLI commands:

```python
model.train()
```

```
yolo train
yolo val
```

Its description also names remote metric streaming and settings such as epochs, batch, imgsz and devices.